**I'm on AZERTY. I heard Claude Code goes by US key positions, so do I have to mentally translate every shortcut?**

You don't need to translate anything. For layouts that rearrange Latin letters, AZERTY among them, Claude Code matches a binding by the letter that the key types. Pressing Ctrl together with the key labeled A triggers `ctrl+a`, so you can write bindings in `~/.claude/keybindings.json` using the letters that your layout produces.

The position rule you heard about belongs to non-Latin layouts such as Cyrillic. There, Claude Code matches Ctrl shortcuts by the key's US-layout position, provided the terminal uses the Kitty keyboard protocol and reports that position.